Tired of runs that sit waiting, a developer at a photo-printing service considers a shortcut: approve everything that the Claude agent asks about. The agent sorts order files unattended over the weekend. In Claude Managed Agents, the waiting comes from the `auto` permission policy, under which a tool call can pause for approval. The application's loop over the session event stream supplies the answer. In the PHP SDK the loop recognises a paused call like this:

```php
foreach ($stream as $event) {
    if (in_array($event->type, ['agent.tool_use', 'agent.mcp_tool_use'], true) && $event->evaluatedPermission === 'ask') {
        // Paused for a decision: answer through $client->beta->sessions->events->send()
    }
}
```

Here `$stream` comes from `$client->beta->sessions->events->streamStream()`. The shortcut is the wrong fix, because an application should never answer `allow` to every paused call. For a weekend run with nobody watching, the answer to send is `deny`.